**One user question triggered a dozen API calls because of tool use. That counts as twelve toward the next mode refresher, doesn't it?**

It counts as one. The refresher is the one-line system reminder that orchestration mode is still active, and Anthropic's Python example for the Claude API spaces it by user turns. The increment sits in `ModeAgent.turn`, before the inner tool loop begins:

```python
self.messages.extend(self._due_system_messages())
self._turns_since_reminder += 1

for _ in range(MAX_MAIN_TURNS):
    ...
```

However many requests that `for` loop makes, the counter moves once per `turn` call. It drops back to 0 whenever `MODE_ENTER` (the full mode text) or `MODE_REFRESH` (the refresher) goes out, so size `TURNS_BETWEEN_REFRESHERS` in user turns. Both reminders are mid-conversation system messages, which depend on model and platform support.